**"Zero" with stated limits**

Some retention remains possible even when Anthropic has agreed not to keep an organization's Claude API prompts and responses at rest after each response is returned. Legal compliance and combating misuse are the two grounds for it, and a dedicated article on privacy.claude.com about zero data retention describes what Anthropic continues to hold. The agreement with these terms is called legacy zero data retention, shortened to Legacy ZDR.